`speed: "fast"` on a Claude Messages API request opts that request in to fast mode, which gives up to 2.5x higher output tokens per second at premium pricing. With the Anthropic Python SDK and Claude Opus 5.5:

```python
client = anthropic.Anthropic()

response = client.messages.create(
    model="claude-opus-5-5",
    max_tokens=4096,
    speed="fast",
    messages=[
        {"role": "user", "content": "Write unit tests for a date parser"}
    ],
)
```

Certain models need more than this field: their Messages API requests must also carry the `fast-mode-2026-02-01` beta header. On Microsoft Foundry, `speed` is left out because the deployment sets the speed.